**Five minutes or one hour for Messages API threads?**

*I've seen both numbers quoted for message thread lifetime. Which do I design around?*

Design around five minutes. For message threads, the beta Messages API feature that keeps a conversation so later requests send only new messages, the two figures mean different things. Plan for a thread to expire 5 minutes after the last response that the API stored. The one-hour figure is an upper bound on deletion: the API deletes every thread no more than 1 hour after its last use. It is not a promise that a thread stays usable that long. Threads are best-effort, so your application keeps the whole conversation on its own side regardless.